**The two halves of code review in a preserved thinking migration**

Code review in the Claude API's preserved thinking migration pairs an optional regex scan, `prefix_diff.py --scan`, with a mandatory manual read. The read covers prompt assembly, tool declaration, history management, injection, modes, tools listed in the prompt, persistence, thinking handling and sessions, where edits to already-sent content hide. It happens regardless of how many leads the scan prints. Such edits matter on models like Claude Fable 5.2 and Claude Haiku 5.5, where each `thinking` block's `signature` records the `system` prompt, tools and messages before it.